**User data backup for Claude Desktop on 3P on Windows**

Backing up user data is the step that comes before replacing the standard package with the offline package on Windows devices running Claude Desktop on third-party (3P). Claude Desktop on 3P is the standard Claude Desktop app plus a managed configuration that activates third-party inference mode. The order is fixed: administrators should make the backup first and replace the package second. The backup and the replacement each have their own guide.